**If the user never mentions a value my tool needs, will `strict: true` fill it in correctly?**

No. Strict tool use in Claude's Messages API controls the shape of a tool's input, and it can't supply a fact the request never gave. Making the field nullable, for example `str | None` in a Python Pydantic class, lets null stand in for the missing value.

A Claude Academy demo recorded in September 2026 on Claude Haiku 4.5 (`claude-haiku-4-5`) showed this. Of 100 requests to queue drawing sets for an engineer's stamp, 28 never mentioned a license. The schema allowed null for the license number, and all 28 came back null. Newer models may give different results.